**Q: I never put `disable-model-invocation` in any of my Claude Code slash commands. I've been assuming that means both Claude and I can run them. Have I got that right?**

You have. The field defaults to false, and the frontmatter reference in the plugin-dev plugin's command-development skill describes three things that hold in that state. The command is available to the SlashCommand tool, Claude can invoke it programmatically, and it remains available for manual invocation by you. A command like this one, which omits the field, is open to both routes:

```markdown
---
description: Review code for issues
---

Review this code for common issues and suggest improvements.
```

Only setting `disable-model-invocation: true` takes the command away from the SlashCommand tool.